**Turning off Auto mode for Code sessions**

A new Code session in Claude Desktop on 3P (Claude Desktop connected to a third-party provider such as Google Cloud's Agent Platform) normally opens in Auto mode, one of the app's permission modes. This is the starting behavior, so an organization that does not want it has to switch it off deliberately. The admin does that by setting `autoModeEnabled` to `false`; while the key is left alone, Auto mode stays on offer in Code. Whether to allow Auto mode is among the permission choices to agree on with the security team ahead of rollout.